Trimming tool definitions in the middle of a turn can break a Claude API conversation in two situations. In one, Claude called `web_fetch` beside an application-run tool, and a resume request without `web_fetch` is rejected with a 400 ending ``but no `web_fetch` tool was provided``. In the other, a response stopped with `pause_turn` on a `server_tool_use` block not yet executed, and a continuation missing that tool gets a validation error. Both are avoided by resending the unchanged `tools` array.